An engineer weighing a move to a lower model tier on the Claude API may feel sure of both models' rates. That recollection is not an accepted input to a cost estimate. The comparison is run on prices fetched during the review, and the same rule covers any other lever (cost-cutting change) that gets sized. In `/claude-api cost-optimize`, the place those per-model prices always come from is Anthropic's Pricing page.